**`access_type` and other beta user profile names in the Anthropic Python SDK**

`access_type` replaced `relationship` on beta user profiles in version 1.3.0 (2026-09-01) of the Anthropic Python SDK, which removed `relationship` and added `external_user_onboarded_at`. `external_user_details` and the beta value `user-profiles-2026-09-04` were added in version 1.5.0 (2026-09-10). `workspace_id` became a parameter of the user profiles methods in version 1.6.0 (2026-09-15).